**Reading the full "is not matched by file permission checks" warning in Claude Code**

The full warning names the permission rule, its source in parentheses, and the replacement to write:

```text
Permission deny rule (.claude/settings.json): Write(docs/**) is not matched by file permission checks — only Edit(path) rules are. Use Edit(docs/**) instead (Edit rules cover all file-editing tools).
```

The source is a settings file path, or the flag itself for `--allowed-tools` and `--disallowed-tools`. A `claude-settings-<hash>.json` path that doesn't exist on disk stands for an inline `--settings` value, so you fix the JSON passed to that flag.